Reviewing a junior colleague's new-company report, a financial modeler sees a ten-line summary of earnings and suspects it is too thin. The initiating-coverage skill in the equity-research plugin of Anthropic's anthropics/financial-services repository has a quality checklist that confirms it. The initiation report needs a full income statement of 40-50 rows with 5 years historical plus 5 years projected. It also needs a full cash flow statement of 30-40 rows and a full balance sheet of 35-45 rows. Revenue gets three tables of its own: by product at 20-30 rows, by geography at 15-20 rows, and by channel at 10-15 rows. Measured against those counts, the ten-line summary falls at least 30 rows short of the income statement the checklist asks for.